Developers who want to let people log in with a Claude account, and who already know OpenID Connect, have two differences to plan for: the default ID token signature is ES256 instead of RS256, and the app can't force the person through a new sign-in. Those are the known exceptions in signing in with Claude, whose flow and ID token conform to OpenID Connect Core 1.0 and whose discovery document conforms to OpenID Connect Discovery 1.0. An app may skip pushed authorization requests (RFC 9126). As a Beta Service, the feature may alter its behavior, parameters or endpoints.